**Locking the effort level across an organization**

An admin who wants to fix the effort level for an organization that uses Claude Code has had a setting for this since version 2.1.340. That release of Anthropic's terminal-based coding tool extended managed settings with an option that locks the effort level at the organization's scope. The option is named `lockedEffortLevel`.